A student working through the Claude Academy course "Claude with Google Cloud's Vertex AI" wants her homework-helper project to look up current information online. She has a half-finished Python dictionary on screen and is unsure which keys belong in it.

Claude's built-in web search tool is what she needs, and the course enables it with a schema object that has three required fields: `type`, `name` and `max_uses`.

```python
web_search_schema = {
    "type": "web_search_20250305",
    "name": "web_search",
    "max_uses": 5
}
```

The `type` is the exact string `web_search_20250305`, and the `name` is `web_search`. The third field, `max_uses`, limits how many searches Claude can perform and is set to 5 here. Once the dictionary is in her tools list, Claude decides when to search and handles the whole search process itself.